**Which beta headers bring an MCP server into a running Claude conversation?**

Suppose a conversation on the Claude Messages API is already under way and you want an MCP connector server's tools to become available from the next turn. This beta feature needs exactly two headers. One slot is a choice between two dated versions, `mcp-client-2026-11-21` and `mcp-client-2026-09-15`: never send both, and confirm that the platform you call accepts your choice. The other slot is fixed and holds `inline-tools-2026-09-15`. With the later MCP version, the Python SDK argument reads:

```python
betas=["inline-tools-2026-09-15", "mcp-client-2026-11-21"]
```